**Q: My default cloud environment in Claude Code is fine for daily work, but I want one session on our self-hosted environment. Do I have to change my settings and then change them back?**

You don't. Pass the `--environment` flag with the self-hosted environment's ID, which starts with `ccpool_`. For the one cloud session it creates, that flag takes precedence over `remote.defaultEnvironmentId`, the setting that holds the default environment for cloud sessions created from the Claude Code CLI.

The override covers only that session. Other cloud sessions that you create, for example with `claude --cloud`, still go by `remote.defaultEnvironmentId`. If the key is unset, Claude Code picks an environment from your list.